"Stale" is the label that the rfq-to-quote skill in Claude for Manufacturing gives an inquiry whose customer never answers the questions sent back. It surfaces after an interval taken from `MFG_RFQ_STALE_DAYS`, the profile, or a default of 5 business days, as defined by the `customer-inquiry-intake` skill. A stale inquiry brings along its provisional recommendation and the questions still open, which lets the estimator either quote it with exclusions or drop it deliberately. Declined inquiries never appear as stale, since a decision has already been made on them.